Developers who use VS Code, Cursor or Devin Desktop get a native extension, while those on JetBrains IDEs get a terminal plugin. These are the two editor integrations that Anthropic offers for Claude Code. A developer can also start from the terminal, where Claude Code works with the command line tools that the developer uses and sits alongside popular IDEs.